**Finding out where the audit evidence is thin**

Nadia leads engineering at a scheduling app company, and her CEO keeps asking whether they are ready for the SOC 2 audit. She has a full folder and no sense of what is missing from it.

Given that folder in the Claude desktop app, Claude Cowork reviews all of it, produces a rename mapping organized by control area (a category such as Access Control or Incident Response), identifies coverage, and flags potential gaps.

The report can include a document inventory by type: policies, procedures, contracts and agreements, evidence and logs, and training records. It can separate well-covered control areas from those that may need attention, and it can name gaps such as no evidence of incident response testing or no restoration test evidence for backups. Nadia includes her audit scope or control framework in the prompt so that Claude can categorize against it.